A developer building a remote home-inspection tool expects most homeowners to join from a phone's browser. They need to flip to the rear camera to show a leaking pipe, the video stutters on older handsets, and the inspector sometimes wants a homeowner to present a document.

The Zoom plugin's troubleshooting guide has a short table for the Zoom Video SDK on mobile browsers that answers all three needs. Camera switching uses the `MobileVideoFacingMode` enum. Performance issues are handled by lowering video quality. Screen sharing is limited on mobile browsers, so the guide says to use a desktop for sharing. A homeowner with a document to present would therefore do better joining from a computer.